Tests for Rust code that calls the Claude API can run against canned replies, checking afterward what the code sent. Anthropic's Rust SDK, still in beta, supplies a mock client for this purpose: `MockHttpClient`, in `anthropic::transport::mock`. It is an optional part of the `anthropic` crate, and the Cargo feature that includes it is `test-util`.

```bash
cargo add anthropic --features test-util
```